An artifact may be tuned against an eval on a single model and then used with several in a Claude-powered app. Since different models fail in different ways, the improvement seen on the tuning model cannot be presumed on the rest. One more run of the winner on each additional model, done ahead of any recommendation and with results broken out by model, supplies the missing evidence. `/claude-api hillclimb` calls this the second-model check.